"Deploying AI from pilot to production," an Anthropic article from September 14, 2026, describes what happens when an organization has no single owner responsible for AI costs and outcomes. According to the article, three things become difficult without that owner as an AI program scales: measuring success, making tradeoffs, and maintaining accountability.